**`tool_result` turns and per-message effort**

`tool_result` blocks are sent in `user` turns during tool use, but a turn made up of nothing else isn't new input for per-message effort, the Claude API beta (select models) that changes effort through a `system` message. A level that is waiting to start passes over such a turn. It takes hold only once a `user` turn with new input appears in the conversation.